The Flipsnack connector for Claude, which works with the digital flipbook collections in a Flipsnack account, has 12 tools:

- `collection_create`
- `collection_delete`
- `collection_get_collection`
- `collection_get_embed`
- `collection_get_list`
- `collection_get_permissions`
- `collection_get_reader_stats`
- `collection_get_stats`
- `collection_send_email`
- `collection_set_permissions`
- `collection_update`
- `user_get_stats`

The connector uses Flipsnack's own API, and it requires admin access to a Flipsnack workspace on a paid plan.